# Pull Request Description: Trial Claude Fable 5.2 in the Contract-Drafting Assistant

**Why now.** Our assistant runs on Claude Fable 5.1, which Anthropic classes as "Active (legacy)". Nothing is broken: the model has been available since September 1, 2026, and its retirement will come no sooner than September 1, 2027. Anthropic suggests considering Claude Fable 5.2, the current Fable model, so this change routes new conversations to it behind a flag.

**What gets cheaper.** Base prices per million tokens fall by 20%, from $10 to $8 for input and from $50 to $40 for output. Prompt cache reads, which bill previously stored prompt content, cost 2.5% of base input on both models, so they go from $0.25 to $0.20 per million tokens. I left that percentage as a per-model setting. Claude Mythos 5.1 and Mythos 5.2 also use 2.5%, but Claude Opus 5.5, Opus 5.6, Sonnet 5.5 and Sonnet 5.6 use 5%, and other models use 10%.

**What matches on both models.**

- Context window of 1M tokens and max output of 128K tokens
- Adaptive thinking, always on
- Default `effort` of `high`
- Reliable knowledge cutoff of June 2026

**Deliberately left out.** Conversations already in progress stay on Claude Fable 5.1. They contain its thinking blocks, and the preserved thinking rules determine when those blocks remain usable after a model switch or a change to the conversation. I have not yet checked our case against those rules.

**For reviewers.** We lower the effort level for short follow-up questions through per-message effort, the feature for changing effort partway through a conversation without invalidating the prompt cache. Please check that code path against the Claude Fable 5.2 migration guide before approving.